Destroying or replacing a Terraform-managed memory store deletes it, so the Anthropic Terraform provider blocks both actions by default. Getting past the block takes two steps in order: turn the protection off and apply that change, then perform the destroy or replacement.

```terraform
resource "anthropic_beta_memory_store" "example_beta_memory_store" {
  name                = "team-runbooks"
  deletion_protection = false
}
```

The switch involved is the Boolean `deletion_protection` argument of `anthropic_beta_memory_store`, which is `true` unless set otherwise.